**Q: After a Claude Security scan, do I get to keep using Mythos 5 in Claude Code to fix what it found?**

Running the scan does not give you that. Claude Security, Anthropic's vulnerability scanner for codebases, has run its scans on Claude Mythos 5 since August 21, 2026, and afterward you can open Claude Code on the web to implement a fix. Interactive patching, however, uses the models your organization has access to in Claude Code. Anthropic states that the Mythos scan itself does not extend Mythos access to other surfaces. There is also a review requirement: every patch must be reviewed and approved by a human before it can be implemented.